Two search results can share a topic and still deserve to stay apart. That holds if they reach different conclusions, if they voice the differing viewpoints of different people, if they cover different time periods, or if the information changed meaningfully from one source to another (v1 vs v2 of a decision, for example). These exceptions to merging duplicates appear under "What NOT to Deduplicate" in the knowledge-synthesis skill, which Anthropic includes in its enterprise-search plugin to guide Claude.